**How do I read a Claude telemetry destination through Google Cloud?**

*Our Claude access is the Anthropic-managed option on Google Cloud. What URL and auth do I use to look up one OpenTelemetry destination?*

On Google Cloud (Anthropic managed), call the beta Retrieve a Telemetry Destination endpoint through `claude.googleapis.com`, and use an access token from gcloud as the bearer token:

```bash
curl https://claude.googleapis.com/v1/projects/$ANTHROPIC_GOOGLE_CLOUD_PROJECT/locations/global/claudeOrganization/invoke/v1/organizations/telemetry_destinations/$DESTINATION_ID \
    -H 'anthropic-version: 2026-10-21' \
    -H "Authorization: Bearer $(gcloud auth application-default print-access-token)"
```

The familiar path `/v1/organizations/telemetry_destinations/{destination_id}` comes at the end, after a prefix holding your project (`ANTHROPIC_GOOGLE_CLOUD_PROJECT`), the `global` location and `claudeOrganization/invoke`. Fill `DESTINATION_ID` with the destination's `tdst_...` ID. The response reports its configuration, state and most recent delivery results.